An infrastructure engineer named Hana has three commits on a feature branch, some staged edits, and an uncommitted change to a `*.tfvars` file. Before starting a deep cloud review in Claude Code, she wants to know what it will look at.

That review is ultrareview, started with `/code-review ultra`, and it has its own scope. It compares her current branch against the repository's default branch. It also takes in the uncommitted and staged changes in her working tree, so unfinished work is part of the comparison.

Her variables file is a special case. For uncommitted changes to files named like credentials or keys, such as `.env` and `*.tfvars` files, Claude Code follows the rules for uploading a local repository to a cloud session. Ultrareview requires authentication with a claude.ai account, among other requirements.